**What is Onfire, and what is it doing in the Claude marketplace?**

Onfire describes itself as an AI revenue-intelligence platform for technical-buyer GTM. GTM stands for go-to-market, the work of finding and selling to customers, and in Onfire's case those customers are technical buyers. On the Claude marketplace, Onfire is listed as a connector that can be added to Claude, under the tagline "GTM intelligence, prospecting, and buying signals." The connector brings Onfire's data and analysis into Claude through a set of named tools, including `ai_prospecting`, `account_research` and `query_intent_signals`.